`Tabs` is the Claude Code keybinding context for tab navigation components. Its `tabs:next` action goes to the next tab and defaults to Tab and Right. Its `tabs:previous` action goes to the previous tab and defaults to Shift+Tab and Left. In a tabbed dialog, both actions switch tabs while the tab row has focus. Some dialogs, such as `/help` and `/sandbox`, also accept the tab-switching keys from inside a tab's content.